**I'm lifting the Cookbook's multi-agent notebook into my project. Which parts are scaffolding I should keep, and which are just demo?**

Keep four pieces from the Claude Cookbook recipe "Async multi-agent orchestration" (June 2026, Anthropic Python SDK with asyncio). The `Hub` class gives each agent an inbox and delivers messages between them. The `run_agent` function runs one agent with its system prompt, first user turn and tools. Then there are two team runners: `run_team` for a fixed N-agent team, and `run_spawn_lead` for a lead that spawns subagents dynamically.

The rest is yours to supply: the task and the tools. The introductions in the team demo and the `sleep` tool in the spawn demo carry no domain logic, so your own tools go into `tools` and their handlers into `extra_dispatch`.